A freelancer builds assistants for several clients, among them a theatre's box office. Before anything is written to the Claude API, she wants proof of which account will receive it and what will happen there.

`ant apply` (`ant` CLI 1.30.0 or later) gives her that check when it runs in an interactive terminal. It first prints a plan listing the credentials, host, organization and workspace it will use. A row for each file follows, showing the planned action, such as a create or an update:

```text
± Name                    Plan
+ ./agents/summarizer.md  create

Resources  + 1 to create

Apply these changes? (y)es / (n)o / (d)etails
```

The command then waits for her answer. If the workspace is wrong, she answers `n`. Typing `d` shows details first: the fields of each new resource, or a field-by-field diff of each update. Once satisfied, she approves with `y`.